**Q: My app uses `code_execution_20250825` with Claude and it works fine. What would I gain by moving to `code_execution_20260120`?**

Two capabilities. `code_execution_20250825` supports Bash commands and file operations, and it behaves the same way on every supported model. `code_execution_20260120` keeps those and adds REPL state persistence and programmatic tool calling, in which code running in the sandbox can call the other tools in your request. Use `code_execution_20260120` or a later version whenever you need either one. In the Python SDK, the version is set in the tool definition:

```python
tools=[{"type": "code_execution_20260120", "name": "code_execution"}]
```

The exception is Claude Haiku 4.5, where neither addition is available.